**`onChatNewMessageNotify()` and `onCommandReceived()`**

`onChatNewMessageNotify()` and `onCommandReceived()` are delegate callbacks in the Zoom Video SDK for Linux, meaning methods that the app implements in its delegate in order to receive data from others. The first one receives incoming chat messages. The second one receives commands, the custom messages that participants send to each other over the command channel (`IZoomVideoSDKCmdChannel`) with a call such as this:

```cpp
cmd->sendCommand(user, "custom-command-data");
```